A pipeline that sets up a workspace in one Terraform configuration and deploys Managed Agents resources into it from another needs a credential for the second stage. In the beta Anthropic provider, the first configuration can supply it by creating a federation rule for the new workspace. One more resource has to sit beside the rule, in that same first configuration, to make the rule's service account part of the workspace. Its type is `anthropic_workspace_service_account`, and it is required whenever the rule route is chosen.